**Q: My plan is to export the Claude Desktop config with our API key and push it to 300 laptops. The key is hidden in the export, isn't it?**

It isn't. When Claude Desktop on 3P uses Claude Platform on AWS with **Credential kind** set to **Static API key**, the exported configuration file stores that key in plain text. Deploying the file would copy the key onto all 300 laptops. For a rollout to many devices, choose one of two other methods. AWS sign-in has people sign in through your IAM Identity Center, and their own AWS credentials sign each request, so no key is shared. Alternatively, use a helper script on each device that prints a short-term key.